# How sign-up from a Claude connector works

A developer who publishes a connector for Claude can let new users create an account in the developer's application at the moment they add that connector. The person uses their Claude account to sign up. When someone adds the connector from the Connectors Directory or from a chat suggestion, Claude displays a dialog box that offers **Continue with Claude**.

The person's choice in that dialog box changes the request that Claude sends to the developer. **Continue with Claude** adds the parameter `idp_hint=claude`, which asks the developer to sign the person in with Claude and skip the login form. **Use a different login** sends the request without the parameter.

Two separate requests make up the flow, and the second happens inside the first. The outer one is Claude's request: it goes to the developer's authorization server and asks for access to the person's account in the developer's product. The inner one is the developer's sign-in request: it goes to `auth.claude.com` and asks who the person is. The person approves the inner request on Claude's approval page.

Several places in Claude can display the dialog box, but Claude's request is identical from all of them. A developer therefore writes one implementation, and it covers every entry point.

Signing in with Claude is a Beta Service. It is prerelease software provided under the developer's agreement with Anthropic, such as the Commercial Terms of Service, together with the Service Specific Terms. Endpoints, parameters and behavior can change while the beta lasts, and the feature might not be suitable for production use.